**Briefing: Questions About the Abstractor's Role in Lighthouse**

Lighthouse is Carta Healthcare's clinical data abstraction platform, built on Claude in Amazon Bedrock. It produces registry-ready data from patient records, a job that trained abstractors perform by reading charts and reconciling conflicting documentation. These answers draw on Anthropic's April 8, 2026 profile of the company in the "How startups build with Claude" series.

**What happens when a field is extracted incorrectly?**
The abstractor who finds the problem describes its cause, including edge cases, patterns in the documentation, and gaps in the prompt. Carta Healthcare feeds that account directly into how Claude handles the registry data point, which makes prompting the channel for clinical expertise.

**How quickly does a correction go out?**
Anthropic's profile says the explanation becomes a revised prompt that ships the same day. It attributes the speed to Carta Healthcare having prioritized context engineering early on. Context engineering means controlling which information the model is given and in what order.

**Has the timeline for a whole registry changed?**
Hannah Glaser, Applied AI Applications Manager at Carta Healthcare, said it has. With abstractor feedback going straight into prompts, she reported, "What used to take months of engineering and QA per registry now ships in a week." Her one-week figure concerns work per registry, while the same-day figure concerns a revised prompt.

**How do abstractors view the tool?**
The profile quotes one of the company's abstractors, who is not named: "Lighthouse doesn't replace my judgment. It enhances it." Abstractors can see the evidence and Claude's rationale behind each extracted data point and check them before relying on an output.